**Can I scope `roles/claude.user` to a single workspace? I figured one workspace per team would keep our self-hosted Managed Agents workers apart.**

Workspaces won't give you that separation on Claude Models on Google Cloud (Anthropic managed). A self-hosted worker holds `roles/claude.user` on the project, and that role reaches every workspace in the project. A worker for the search team and a worker for the billing team in one project would each have access across all of its workspaces.

The boundary to use is the project. Give each team that needs separate access its own project. Each of those projects also means its own Anthropic organization, so include that in your planning.